A Claude Code session on the Anthropic API can run on a different Opus version than the ID it was started with. By default, it uses whatever model the `opus` alias resolves to when the starting ID belongs to Claude Opus 4 or Claude Opus 4.1. This launch, for example, lands on the `opus` alias's model:

```bash
claude --model claude-opus-4-1
```